**Where to find the reasoning between Claude tool calls**

An agent built on the Claude API may reason after one tool call and before the next, and on certain models that reasoning has a fixed location. The Sonnet models with this property are Claude Sonnet 5.5 and 5.6. For Opus, they are Claude Opus 4.7, 4.8, 5, 5.5, and 5.6. Claude Fable 5, 5.1, and 5.2 qualify, as do Claude Mythos Preview and Claude Mythos 5, 5.1, and 5.2. Whenever these models reason between calls, the reasoning is delivered in thinking blocks.